A junior engineer at a language school launches the Flutter app she is building, and the video feature fails at startup. No readable message tells her what went wrong, and she has nothing useful to pass to her team lead.

The Flutter setup guide in the Zoom plugin, a partner-built Claude plugin in Anthropic's knowledge-work-plugins GitHub repository, addresses this case. The call that starts the Zoom Video SDK is `initSdk`:

```dart
final zoom = ZoomVideoSdk();
await zoom.initSdk(InitConfig(
  domain: 'zoom.us',
  enableLog: true,
));
```

If initialization fails without a clear error string, the guide advises wrapping `initSdk` with `PlatformException` handling. She catches that exception around the call and surfaces three of its values in the app's UI logs: `code`, `message` and `details`. With those visible on screen, she has concrete information about the failure to read and report.